**How to add fallback credit to retry code that already exists**

If an application already resends refused Claude requests to another model, fallback credit lets that retry claim credit for input that the first model read from its cache. The retry carries a token taken from the refusal.

1. **Confirm the platform.** The feature is in beta on Microsoft Foundry, Claude Platform on AWS, the Claude API, Amazon Bedrock and its bedrock-runtime variant, and Claude Models on Google Cloud (Anthropic managed or Google managed). On Amazon Bedrock and Google managed deployments the token is bound to your caller identity, because workspaces don't exist there.

2. **Confirm the model.** Ten are supported: claude-fable-5, claude-fable-5-1, claude-fable-5-2, claude-mythos-5-1, claude-mythos-5-2, claude-opus-5, claude-opus-5-5, claude-opus-5-6, claude-sonnet-5-5 and claude-sonnet-5-6.

3. **Build the beta list once.** Include `fallback-credit-2026-07-01` and use the same list for the first request and the retry. A beta present on one side only can fail the request match, and the error reads exactly like a body difference: `fallback_credit_token: request body (including render-shaping fields such as tool_choice/thinking) does not match the original refused request`.

4. **Keep `fallbacks` off the retry.** A retry that sends both `fallbacks` and a token returns ``fallback_credit_token: cannot be combined with `fallbacks` ``. Taking `fallbacks` out clears it.

5. **Let the API say which settings to drop.** The retry has to match the refused request, so code that tidies or trims fields can break redemption. When the fallback model rejects settings that the first request used, the API names them in `fallback_credit_token: {fields} must be omitted from the retry to redeem the token`. Remove the listed fields and send the request again with the same token.